**Q: I'm on the Claude Tag analytics page and can't find where to raise a channel's spending cap. Is the button hidden because I'm not an Owner?**

Nothing is hidden from you. The Claude Tag analytics page at `claude.ai/analytics/claude-tag` has no controls for anyone; it only reports spend. Viewing it doesn't take the Owner role either, because anyone with permission to view your organization's Analytics dashboard can open it.

A spend limit, the cap on how much of your usage balance Claude Tag can draw each billing period, is changed on the usage page at `claude.ai/admin-settings/usage/claude-tag`. The analytics page and the usage page link to each other, so you can follow the link from where you are.